For each new title, a board game publisher's main agent sets up its own helpers. A script it runs defines a playtesting agent, starts it, and stores the login that the helper needs.

On Claude Managed Agents (beta), this pattern falls under the Claude API restrictions when the script runs in a cloud sandbox with `limited` networking and `allowed_hosts` lets it reach `api.anthropic.com`. Affected sandbox code includes code that:

* creates or updates agents, sessions, environments, or deployments
* saves vault credentials with API calls
* redeems a fallback credit

The publisher's script creates an agent, creates a session and saves a vault credential, so all three steps need review. The remedy is to find the affected calls and move them out of the sandbox. Many are accepted before December 14, 2026, and some errors arrive in stages, so a setup script that still runs should move before then.